An older message can be missing from Claude's results even though it still exists in Microsoft 365, if a retention policy has moved it out of the primary mailbox and into the separate archive mailbox. The Archive folder inside the primary mailbox is a different place and is searched, as are shared mailboxes that the user can access. The location that the Microsoft 365 connector's email search leaves out is the Online Archive mailbox, or In-Place Archive.